**Where's the global toggle to make Claude Tag speak only when mentioned?**

There isn't one. For Claude Tag (Claude in your Slack channels), mention-only is a per-channel setting. Set `How Claude participates` to `Only when @-mentioned` in any of three ways:

- on the channel's General tab in Organization settings
- on the channel's Configure page
- by telling Claude Tag in the channel

The choice then holds for everyone in that channel. One restriction applies when `Channel member edits` is set to `Block`: channel members can use neither the Configure page nor a request in the channel to change it. A channel manager assigned to the channel can still make the change on the Configure page.